`drop_block` is the Claude API behavior that discards a `thinking` block that no longer matches its conversation instead of failing the request, on models with preserved thinking such as Claude Fable 5.1. It is one of two ways to handle recurring (tier 3) breaks like keep-tail or background compaction when the `compact-2026-09-04` beta is not in use, because no append-only client-side form exists then. The harness sends `drop_block` from the swap onward, or strips the thinking from the kept turns. The recommended shape is simple compaction, done synchronously.